**`BetaManagedAgentsInjectionLocationUpdateParams`**

`BetaManagedAgentsInjectionLocationUpdateParams` is an object in the beta Claude API for Managed Agents vault credentials. It changes which parts of an outbound request the credential's secret is substituted into. Its optional booleans are `body`, for a placeholder in the request body, and `header`, for a placeholder in a request header value. A location that is left out keeps its current setting. After the change, at least one location must be enabled.

```
body: optional boolean
header: optional boolean
```